# Annotated request sequence: four calls around a compaction

This trace follows a chat application on `claude-opus-5-6` using Claude API compaction (beta header `compact-2026-09-04`). The application returns thinking blocks and wants the thinking in *kept turns*, the turns after the compaction block, to stay valid. U is a user message, A is Claude's reply and S is a `role: "system"` message in `messages`.

| Call | `messages` |
|---|---|
| Ordinary request | U1, A1, U2, A2, U3 (Claude replies with A3) |
| Compaction request | U1, A1, U2, A2, U3 |
| Next request | block, A3, U4, S |
| Request after that | block, A3, U4, S, A4, U5 |

**Compaction request.** Its `messages` duplicate a request already sent, so the kept turns open with A3, Claude's reply. That sidesteps a merge: when the first kept message shares a role with the last summarized one, or is a mid-conversation system message, the API folds it into the last summarized message.

**Next request.** A3 goes out exactly as stored in history. U1 through U3 are not sent again, and nothing is dropped or inserted between U3 and A3. Editing A3, resending a summarized message, or leaving a gap or an extra message at that boundary would break the conditions for kept thinking. S restates an instruction and sits directly after U4. Had it gone before A3, it would have invalidated A3's thinking, and the same happens to any kept thinking that follows a system message placed between kept turns.

**Request after that.** The first four entries stay where they were. A4 and U5 are appended after S, which does not move to the end.